**Q: What does etoro's chief executive say he values in Claude?**

Yoni Assia, etoro's founder and CEO, points to taste and decision-making. Anthropic's case study on the trading and investing platform quotes him as saying, "We feel Claude has the best taste and decision-making capabilities." This is Assia's assessment on behalf of etoro. The case study connects it to etoro's model choice: the team selected Claude Opus 4.6 and Claude Opus 4.8, working through Claude Code, to write most of its new mobile app, and judgment was what set Claude Opus apart for the team.